The origin check comes ahead of every other test on a checkpoint (signed log commitment) from the Access Transparency transparency log, a beta feature of the Compliance API. Take the checkpoint's first line and compare it byte for byte with the origin you derived from your organization UUID. For UUID `25f6429a-3293-49bf-afed-cb312911554b`, the expected value is `axt.anthropic.com/25f6429a-3293-49bf-afed-cb312911554b`. Any difference means the checkpoint is rejected before further work is done on it.